**Create Skill on Google Cloud (Anthropic managed)**

Google Cloud (Anthropic managed) exposes Claude's Create Skill endpoint under `claude.googleapis.com`, with the project, the `global` location and the workspace ID in the URL path, followed by `/invoke/v1/skills`. The multipart POST uploads files in `files[]`, sets `anthropic-version: 2026-10-21`, and authenticates with a bearer token printed by `gcloud auth application-default print-access-token`.

```bash
curl https://claude.googleapis.com/v1/projects/$ANTHROPIC_GOOGLE_CLOUD_PROJECT/locations/global/workspaces/$ANTHROPIC_GOOGLE_CLOUD_WORKSPACE_ID/invoke/v1/skills \
    -H 'Content-Type: multipart/form-data' \
    -H 'anthropic-version: 2026-10-21' \
    -H "Authorization: Bearer $(gcloud auth application-default print-access-token)" \
    -F 'files[]=@/path/to/file'
```